**The 8 MiB response limit for MCP servers**

The 8 MiB response limit is a rule of the self-hosted Claude Managed Agents server, which organizations request access to through their Anthropic account team. It applies to Model Context Protocol (MCP) servers, the services that give agents tools for working in other systems, such as an issue tracker. Any response that is larger than 8 MiB is refused. This differs from the handling of long results within the limit, which the server stores, although the model might read only part of them.